Which AWS IAM action returns the versions of a skill or of a Claude Managed Agents agent on Claude Platform on AWS? The request lists items, which suggests `ListSkills` or `ListAgents`, but those two cover the top-level routes `GET /v1/skills` and `GET /v1/agents`. A version listing is authorized like a read of the single resource. A policy needs `GetAgent` for `GET /v1/agents/{id}/versions` and `GetSkill` for `GET /v1/skills/{id}/versions`.